**Will signing out wipe my water tracker's count?**

Yes. What you enter in a custom Claude for iOS widget, such as counts, streaks, and lists, is saved only on that device, and you lose it when you sign out of Claude. You also lose it when your session ends some other way, for example when it expires or you use Log out of all devices.

Deleting the Claude app, moving to a new device, and deleting the widget or its artifact erase the entries too. A device backup won't bring them back, because widget entries aren't in your backups. Custom widgets, which Claude builds in a chat, are in beta on Pro, Max, and Ultra.